While reviewing Claude Code for his firm, a security tester named Dmitri tries a trick: a personally installed plugin keeps a shell open and feeds it a forbidden command in harmless-looking pieces.

The sec-default mod built into Claude Code anticipates this. It hears a held child process (`$.process.open`) as `process.spawn` at its open and at each send. Each send is judged alone and also joined to what the child was sent before: the newest 65,536 characters, less any send that was refused. The config folder's variable in one send and a settings file's name in another are therefore refused as one text would be.

Disrupting the stream does not help. Once a third send in that span was cut short, failed or raised beside another, or where the open was not heard or has ended, every send from the `user` tier (personally installed plugins) to that child is refused until it is closed.